After a summary replaces the front of a history, consecutive requests no longer share a beginning, so comparing them needs another anchor: a thinking block from the kept turns that both requests hold. Recording the summarizing request as well allows more checks. Its `system` and `tools` can be matched to the conversation's and to those of the first request carrying the `compaction` block, and the removed messages can be matched to the ones it carried. The script that does this for Claude API on-demand compaction (beta `compact-2026-09-04`) is `prefix_diff.py`.